# Decision guide: hook or skill in Claude Code?

Hooks and skills both change what happens in a Claude Code session, but they work in different ways. A **hook** runs a shell command, HTTP request, MCP tool call, LLM prompt, or subagent when Claude Code reaches a lifecycle event such as `PostToolUse` or `SessionStart`. It fires on its event without Claude deciding anything. A **skill** is a set of instructions that Claude reads and follows. It loads when you type `/<name>` or when Claude matches the skill's description to your task. Because Claude interprets the instructions, the outcome can vary.

Three questions settle most cases.

**1. Must the rule hold every time?** Make it a hook. Writing "never edit `.env`" in a skill or in CLAUDE.md (the project context loaded every session) is a request, not a guarantee. A `PreToolUse` hook that blocks the edit is enforcement.

**2. Is the action identical on every run, with no thinking required?** This also calls for a hook. Typical cases are linting or formatting after edits, rejecting `rm -rf /`, logging, and posting a Slack message when a session ends.

**3. Should Claude decide how to apply the steps, or is the content knowledge rather than a script?** Write a skill. Skills suit workflows that need reasoning, multi-step tasks, and reference material.

| Need | Choice |
| - | - |
| Format on save | Hook |
| Block an unsafe command | Hook |
| Notify Slack at session end | Hook |
| `/release` checklist | Skill |
| API style guide | Skill |
| Debugging playbook | Skill |